**`disableNonessentialServices` and review status**

`disableNonessentialServices` gained an additional effect in third-party deployments with Claude Desktop v4.23118.0 (2026-11-05). It also stopped the Code tab from reading the status of GitLab merge requests and of Gerrit changes. The change was limited to those two systems, and GitHub was not affected.